**Making a new scheduled task local when the dialog won't allow it**

A repository, a GitHub event trigger or an API trigger turns a task in Claude Code Desktop's **New scheduled task** dialog into a cloud scheduled task. A user who wants the work to run on their own machine, in a local folder, should remove the repository or trigger first. The control that then makes the task local, under **Advanced settings** on the **General** tab, is the **Only on this computer** switch.